**Q: I only had four sample documents to share during litigation-legal setup. Will the other skills refuse to run until I add more?**

They will still run. When fewer than 10 seed documents (exemplars such as letters, templates or briefs) were shared across the interview, the cold-start-interview skill of the litigation-legal plugin (anthropics/claude-for-legal) adds a `> LIMITED DATA` note at the top of the practice profile, under the written-on date. It reads:

"This practice profile was written from [N] seed documents and interview answers. Downstream skills will operate but outputs will be thinner until more exemplars are added. Re-run `/cold-start-interview --redo` after collecting more templates to sharpen calibration."

In your case the number would be four, so expect thinner output until you add exemplars.